Suppose an MCP server name is long or contains characters beyond ASCII letters, digits, hyphens, and underscores, and it is unclear whether Claude Opus 5.6 will allow it with the MCP connector. The API itself can answer, because a rejection comes back as a 400 error that spells out the rules for names. Finding out takes one step: send Claude Opus 5.6 a test request carrying that server name.